**`httpx2` and `httpx` in a project's declared dependencies**

`httpx2` is the HTTP library underneath the `anthropic` Python SDK 1.x, and installing the SDK pulls it in transitively, meaning as a dependency of a dependency. That does not replace a declaration when project code imports it. Any module containing a line such as

```python
import httpx2 as httpx
```

is a direct import, so `httpx2` belongs in the manifest. The older `httpx` package remains listed only when the project still uses it for something other than the SDK.